One KMS key encrypts the transcripts, setup probes, review cases, review summaries and review notices that Anthropic writes to an Enterprise Frontier Safeguards (EFS) customer-held S3 bucket on Claude Platform. The transcripts and review roles grant no `s3:PutObject` unless the request asks for SSE-KMS and names the stack's key by its full ARN. In policy terms, `s3:x-amz-server-side-encryption` has to equal `aws:kms`, and `s3:x-amz-server-side-encryption-aws-kms-key-id` has to equal that ARN. The CloudFormation template calls the key `RetentionKey`.